The create user profile request on the Claude API can carry these details about an end customer:

- `access_type`, `name`, and `metadata`
- `external_user_details`, containing `entity_type`, `country`, `reference_id`, `onboarded_at`, `account_status`, `name_hash`, and `email_hash`

Every one is optional, with a single exception: an end customer who buys API access from you needs `access_type` set to `passthrough`. Keep protected health information (PHI) out of all of them, because the user profiles API isn't a HIPAA-eligible service.